Backdrop, the BasaltLabs plugin that puts animated backgrounds behind the chat in Claude Desktop's Code tab, has a short contents list in the Claude marketplace. Under the heading "What's included", its listing names a single component. That component is the file `register.tsx`, and the listing labels its type as Hook.